**Decision guide: two judgment calls while drafting outreach**

Anthropic's small-business plugin (GitHub repository anthropics/knowledge-work-plugins) includes a skill named outreach-composer, which drafts emails to prospects on a business owner's behalf. Its gotchas file settles two questions that come up while Claude writes and revises.

**Should this email cite a result?**

- If actual customer data contains the figure, Claude pulls it from there and uses it.
- If the figure cannot be found in real customer data, the claim stays out of the email.
- If the owner has no comparable result to point to, the message says what the owner does. Claude does not invent evidence to make the pitch stronger.

**What happens when the owner corrects a draft?**

The shared voice profile is the record of how the owner writes, and Claude reads it before drafting. A correction is handled in three steps:

1. Make the change in the current draft.
2. Write the correction into the shared voice profile.
3. Tell the owner that this was done.

The file's sample confirmation is short:

```
Cut it, and noted it in your voice profile so it won't come back.
```

Stopping after step one is the listed mistake, under the gotcha "making the same correction twice". The reasoning is about how an owner reacts to repetition. Someone who has to delete "just following up" from batch after batch decides that the skill is not learning, and that owner returns to writing emails by hand.